Download Eligibility List, an endpoint in the beta User Profiles area of the Claude API, downloads the file of one version of an eligibility list. Its path takes the version's ID as `{eligibility_list_id}` and ends in `/content`, which sets it apart from Get Eligibility List, the endpoint that reads a version. Calling it requires being a platform that Anthropic has approved for this.

```
GET /v1/user_profiles/eligibility_lists/{eligibility_list_id}/content
```